Archive Federation Issuer, a beta Claude API endpoint at `POST /v1/organizations/federation_issuers/{federation_issuer_id}/archive`, authenticates only with an OAuth access token that carries the `org:admin` scope. There are two ways to get such a token. One is to run this command:

```bash
ant auth login --scope org:admin
```

The other is a workload identity federation rule. Admin API keys are not accepted by this endpoint, which archives an external OIDC identity provider registered with the organization.